**`data_dir` and `--data-dir` for Claude Science under WSL**

The `data_dir` line of `config.toml` and the `--data-dir` option set Claude Science's data folder. Under Windows Subsystem for Linux (WSL), the app can't use a data folder on a Windows drive. To start without the work in such a folder, change whichever of the two you use to a folder in your Ubuntu home folder, such as the default `~/.claude-science`. The old folder stays as it is. A non-default folder should be new and empty, because Claude Science can delete files there that it didn't create. The standalone app has closed: access ended December 16, 2026 (January 8, 2027 for Enterprise).